**I want to apply the Windows fix for the Ralph Loop plugin, and I've been hunting in the plugin cache for a folder called `ralph-loop`. That's the right name to look for, yes?**

The Ralph Loop plugin's README gives a different folder name: `ralph-wiggum`. The full location it lists for the cached file is:

```
~/.claude/plugins/cache/claude-plugins-official/ralph-wiggum/<hash>/hooks/hooks.json
```

`<hash>` is a placeholder in that path. This `hooks.json` is the file to edit when the plugin's Stop hook, the bash script that keeps the loop going inside a Claude Code session, fails on Windows because `bash` resolved to WSL bash instead of Git Bash. The edit makes the hook's `command` call `C:/Program Files/Git/bin/bash.exe` explicitly.